Enum value capitalization is a known gap in structured outputs on Claude Mythos Preview and models numbered 5.5 or lower. Claude may return a string that matches an `enum` or `const` value in everything but letter case, typically at the first letter of a word following a space. With this schema, `"Conversation Topic 3"` can appear although the list has a lowercase "t":

```json
{
  "type": "string",
  "enum": ["Conversation Topic 1", "Conversation Topic 2", "Conversation topic 3"]
}
```

Neither an error nor a special `stop_reason` marks the mismatch. JSON outputs and strict tool use are both affected.